**Replacing a credential that the Safety Cases API no longer accepts**

Getting a fresh credential is the remedy when the one used to read flagged messages is revoked, expired, or simply invalid. The Safety Cases API signals each of those conditions with a 401 error on the read. Claude Platform users obtain a new access token for flagged messages. They should also look for an old token left in an environment variable, and unset `ANTHROPIC_AUTH_TOKEN` if it contains one.